**Could the letter invite a lawsuit or touch a business tie?**

A cease-and-desist letter can hand its recipient an opening to file for a declaratory judgment (DJ) in a forum it picks. Weighing size, IP portfolio, litigation history, counsel and forum, Claude is told to flag that likelihood as high, medium or low and give one sentence of reasoning. It also checks for business overlap: being the recipient's customer, having investors in common, or facing a potential acquirer or partner. The `/ip-legal:cease-desist` skill in Anthropic's claude-for-legal repository calls these items DJ-plaintiff risk and relationship risk.